**Who approves agent-written code, and where the record lives**

An auditor looking at an agent-written change needs to know that its author did not also sign it off. When approval runs through branch protection and must come from a person, the agent behind the code cannot approve its own work; the AI review's findings inform that person's decision. The evidence sits in one place, because the pull request history logs findings, fixes, ratings and approvals and so serves as the audit record. Anthropic's "The AI-native SDLC playbook" gives this as the reason separation of duties survives in its play on AI in the PR review loop.